**Computer use loop on Claude Fable 5.1 feels more step-by-step than before. Known behavior?**

Long sessions, Claude API. I assumed a newer model would batch at least as much as older ones.

**Answer:** That assumption doesn't always hold here. Claude Fable 5.1 may issue fewer parallel tool calls (several calls in one response) than earlier models. It shows most in long agent loops where the next reads are only implied rather than requested outright. Computer use fits that description, as do custom coding agents and harnesses built on bash and text editor tools.

The remedy is in the prompt: add an instruction telling the model to batch independent tool calls. If you also run standard function calling on Claude Fable 5.1, that part is unaffected.